A developer building a novel-writing companion wants character notes to carry across sessions. Her agent's tools run on her own server, so she has started writing a script that would copy notes to a bucket and keep dated backups as a history.

Memory stores in Claude Managed Agents (beta) already handle hosting and history: Anthropic hosts each store along with its version history. With a self-hosted sandbox, the worker (the process serving sessions on her server) manages the local side once a session attaches a store:

1. It keeps a working copy under `/mnt/memory/` in the sandbox while it serves the session.
2. It syncs changes back to the store.
3. It deletes the copy when it finishes with the session.

She should treat `/mnt/memory/` as temporary. Access to the store requires the work item's per-session `secret` (`Secret` in C# and Go), since the environment service key is rejected.